Running a TestDino audit of Playwright tests takes five steps in the preferred order. Claude begins by calling the TestDino MCP server's `health` tool, but only when the `projectId` is unknown. Next comes fetching the audit context, followed by a review of the local Playwright target with findings saved in a local markdown file. The fourth step submits the completed report, and the fifth browses or retrieves earlier audits. This sequence is laid out in the TestDino plugin's `testdino-audit` skill.